The history table at a meal kit company has a two-week hole in security sign-off changes, matching a period when the Compliance API was switched off for its Claude organization. A developer has scheduled the import to rerun nightly, expecting the missing rows to appear.

They will not. The Activity Feed, which records attestation changes on the Security posture page as `org_security_control_attestation_updated` activities, never adds activities later for changes made while the Compliance API was off. The same holds for changes from before the feed began recording these activities for the organization. Rarely, the feed can also miss a change of any kind. The developer can stop the reruns, mark the two weeks in the table as a period without coverage, and make sure no report reads the absence of an activity as a sign that nothing changed.